A radio station's show-notes writer will call Claude Opus 5.6 from both `global` and `us` on Claude Models on Google Cloud (Google managed). The addendum is consented to and the model is enabled, so one API step remains for data sharing, which gives Anthropic access to prompts to the model and its responses.

Send a `setPublisherModelConfig` request for `claude-opus-5-6` with these fields:

- `publisherModelConfig.dataSharingEnabledProvider` set to `ANTHROPIC`
- `updateMask` set to `dataSharingEnabledProvider`, without which the request replaces your other settings for the model

The request applies per location, so the station sends two: one for `global` and one for `us`. Check also whether VPC Service Controls protects the project. It blocks data sharing by default, and allowing it takes a support case with Google Cloud. If you need zero data retention, leave data sharing off and contact your account team.